**Can staff send Claude artifacts to people outside our nonprofit? Where do I control that?**

Outside sharing of artifacts is controlled in Organization settings > Artifacts, which an Owner on a Claude Team or Enterprise plan can change. It covers two routes out of the organization: email invitations and links. Anthropic's guidance for nonprofits doesn't prescribe a single value. Instead, set it to match the human-review rule in your AI use policy, the line saying that a staff member reviews anything AI produces before it is sent externally, published, or used to make a decision about a person. Read that rule first, then choose the outside-sharing settings that are consistent with it.